**Q: Claude Opus 4.8 is in my refusal fallback list and I want it to think. What's the one-line change?**

A: Put adaptive thinking on the original request:

```json
"thinking": {"type": "adaptive"}
```

Here's why it's needed. When a request handled by the client-side refusal fallback middleware (beta) leaves out `thinking`, the retry uses the fallback model's own default. On Claude Opus 4.8 that default is no thinking, so an omitted field yields an answer without it, whatever your first model did. Each retry is built from your original request, and sending `{"type": "adaptive"}` there keeps thinking when the middleware hands the call to the fallback model.